**Q: I think best by talking. Is it right that I can ramble through a half-formed plan and have Claude Whiteboards lay it out for my team?**

Yes. Claude Whiteboards, which Anthropic launched in beta on November 10, 2026, is a shared board where a team brainstorms with Claude and collaborates in real time. You can talk through a messy plan out loud, and Claude can turn it into a board that has a timeline with owners and dates. Anthropic also offers a group example, a retro meeting. Everyone adds their notes to the board, and Claude can then group those notes by theme and draft the action items for each person.